**`onHostRequestStartAudio`**

`onHostRequestStartAudio(IRequestStartAudioHandler* handler)` is the Zoom Windows Meeting SDK audio callback that handles a host's request to unmute. In the partner-built Zoom plugin's example, the listener logs the request, confirms that `handler` is non-null, and calls `handler->Accept()`. The example names `handler->Ignore()` as the alternative, leaving the choice to the app's own logic.

```cpp
void AudioEventListener::onHostRequestStartAudio(IRequestStartAudioHandler* handler) {
    std::cout << "[AUDIO] Host requests unmute" << std::endl;
    // Auto-accept or ignore based on your logic
    if (handler) {
        handler->Accept();  // or handler->Ignore()
    }
}
```